**We just turned on file checks for Inference hooks, and I'm not sure how to answer these upload requests. Is there a special reply, and what does rejecting one actually do?**

There's no special reply. In Inference hooks (Claude Enterprise organizations only), a file frame, the request describing an uploaded file, takes the same verdict body as a prompt: HTTP 200 with `{"action": "allow"}` or `{"action": "deny"}`.

`allow` lets the file proceed. `deny` refuses that upload, which means Anthropic doesn't store the file or pass that copy to Claude.

Two limits apply. A deny might not stop text that the app reads itself and sends with the message. And unlike on other frames, your `deny_reason` might not reach the member who uploaded the file, so don't rely on it to explain the refusal.